**Security-first evaluation of MCP servers**

The security-first evaluation process is the step that Anthropic's guide "Scaling agentic coding across your organization" places before approval of any MCP server. MCP, the Model Context Protocol, is the open standard that connects AI models to external data sources and tools. The guide advises a thorough security assessment of four things: data handling, API security, access controls and vendor security posture. It also advises creating a standardized evaluation rubric covering code access, data transmission and third-party dependencies.